**Separate coordinate frames in a mixed request**

Coordinates from a browser call and coordinates from a desktop call are in different frames, even when both come from one Claude API request. Declaring the browser use tool beside the computer use tool, for tasks that stay inside webpages, yields two independent toolsets that each keep their own frame. Your dispatcher therefore has to know the origin of every call, including calls to shared member names such as `key` or `screenshot`. The value that reveals the origin is the block's `toolset_name`.